Anthropic does not control which tools a plugin's developer makes available. It also cannot verify that those tools will work as intended, or that they will stay the same. For these reasons users are told to use plugins only from developers they trust. This caution appears on the Claude marketplace page for GrowSurf, the plugin for managing referral and affiliate programs with Claude.